**Python example: a Claude Managed Agents coding agent without URL fetching**

*Could someone show me the actual Python call? I want the standard tools, just not the one that pulls in web pages.*

The tool you mean is `web_fetch`. Since Claude Managed Agents is in beta, the Python SDK method sits under `client.beta`:

```python
agent = client.beta.agents.create(
    name="Coding Assistant",
    model="claude-opus-5-6",
    tools=[
        {
            "type": "agent_toolset_20260401",
            "configs": [
                {"name": "web_fetch", "enabled": False},
            ],
        },
    ],
)
```

The `agent_toolset_20260401` entry brings in the built-in tools, all on by default, and the lone `configs` entry disables `web_fetch`. Note that `web_search` is a separate tool, which this call doesn't disable.